`ContainerParams`, `SkillParams` and `CodeExecutionTool20260521` are the three key types for Agent Skills in the Claude API Java SDK. The feature is non-beta, which places its requests on `client.messages()` and not on `client.beta().messages()`. Output from a skill is fetched in a separate call to the files client, which takes the id of the file:

```java
client.files().download(fileId);
```